**Q: We've got a Binance account and a Kraken account to add to Tres. If I go back to add the second one, do I lose what I entered for the first?**

You keep it. In step EX-4, the `tres-wallets-upload` skill of the TRES Finance plugin for Claude Code stores each exchange account in a pending queue, a running list of accounts waiting to be created. Claude is told to confirm the addition and display the queue:

```
Queued accounts:
1. My Binance Account (BINANCE_EXCHANGE)
```

It then asks: "Would you like to **add another exchange** or **proceed to upload**?" Adding another loops back to step EX-1, where an exchange is picked, and the queued accounts are preserved. Choosing to proceed leads to step EX-5, the final review.